`doc-calls` is a block in html-plan, a plugin in Anthropic's claude-plugins-community repository that produces a plan as one HTML page. The block shows what changes as call trees, with one call per line. Column 0 holds the mark: `+` for a new call, `-` for a removed one, `~` for a changed entrypoint, `?` for a proposed call (drawn dashed), and a space for context. An entrypoint's text starts at column 2 whether it is marked or not, and each deeper level adds 2 spaces.

```html
<doc-calls title="Scheduling">
<script type="text/plain">
~ <Composer/>          @ web/src/composer/Composer.tsx:41
?   trackScheduled()   @ web/src/metrics.ts:14
    saveDraft()        @ web/src/drafts.ts:22
</script>
</doc-calls>
```